After moving her claude.ai history into Claude Desktop on third-party (3P), a university lecturer deleted thirty throwaway chats and two abandoned projects in the desktop app. A month later she wants her newer claude.ai conversations as well, and she worries that a second run will leave her with two of everything.

Running the **Import from Claude** wizard again is the right way to get them, since each import is a one-time copy and later claude.ai activity arrives only through another import. Importing from claude.ai again does not create duplicates. The side effect concerns her cleanup: chats and projects that she deleted in Claude Desktop since the earlier import come back. She should therefore expect the thirty chats and two projects to reappear alongside the new material. The wizard opens from **Settings > Import & export** with the **Import…** button.